A university's platform engineer syncs her Claude organization's roles into an internal directory. Her script guesses whether it is finished by counting the rows it received, and she would like a direct signal to stop or continue.

The List Compliance Roles endpoint of the Claude Compliance API, `GET /v1/compliance/organizations/{org_uuid}/roles`, gives one in its response. The boolean `has_more` says whether more records exist beyond the current result set. `next_page`, a string or null, is the token that retrieves the next page. Her script reads `data`, checks `has_more`, and when it is `true` repeats the request with the token as the `page` parameter:

```bash
curl -G https://api.anthropic.com/v1/compliance/organizations/$ORG_UUID/roles \
    --data-urlencode "page=$NEXT_PAGE" \
    -H 'anthropic-version: 2026-10-21' \
    -H "Authorization: Bearer $ANTHROPIC_COMPLIANCE_API_KEY"
```

It stops once `has_more` is `false`. The token is opaque, so the script passes it along without parsing it.